**Before and after: creating versus updating a vault credential in Claude Managed Agents (Ruby SDK)**

Two calls in the `client.beta` namespace write an OAuth credential into a vault, the Managed Agents store for MCP server credentials. Comparing them shows what a rotation changes.

Creation is addressed to the vault, because the credential has no ID yet: `client.beta.vaults.credentials.create(vault.id, display_name: ..., auth: {...})`. Once a token refresh has produced new values, the update is addressed to the credential itself:

```ruby
client.beta.vaults.credentials.update(
  credential.id,
  vault_id: vault.id,
  auth: {
    type: "mcp_oauth",
    access_token: "xoxp-new-...",
    expires_at: "2026-05-15T00:00:00Z",
    refresh: {refresh_token: "xoxe-1-new-..."}
  }
)
```

| | Create | Update after a refresh |
|---|---|---|
| Positional argument | `vault.id` | `credential.id` |
| Vault given as | positional | `vault_id:` keyword |
| `type` in `auth` | `"mcp_oauth"` | `"mcp_oauth"` |
| `access_token` | `"xoxp-..."` | `"xoxp-new-..."` |
| `expires_at` | `"2026-04-15T00:00:00Z"` | `"2026-05-15T00:00:00Z"` |
| `refresh_token` (inside `refresh`) | `"xoxe-1-..."` | `"xoxe-1-new-..."` |

The `type` row is the constant one: both calls state `"mcp_oauth"`. The expiry moves later, and the new refresh token stays nested under `refresh`.

The update's layout, child ID first and parent ID by keyword, appears again in the other secret-swapping call. A GitHub repository mounted on a session is a session resource with its own `authorization_token`, and replacing that token looks like this:

```ruby
client.beta.sessions.resources.update(
  repo_resource_id,
  session_id: session.id,
  authorization_token: "ghp_your_new_github_token"
)
```

Here `repo_resource_id` is the resource's ID from `client.beta.sessions.resources.list(session.id)`. Between them, these two update methods replace vault tokens and repository tokens in a setup that already exists.